**First time doing this! Our operator says grants are live on the server. Do I jump straight to creating the vault credential?**

Two tasks come earlier, and both fall to you as the agent's developer. On self-hosted Claude Managed Agents, workload authorization grants (beta) let the server get an OAuth token for each agent. Start by declaring the MCP server on the agent rather than on the session, giving its toolset and exact URL and leaving out the `auth` field. Then have the authorization server allow your agent's ID, plus the ID of each subagent that calls the MCP server, for that MCP server and scope. The vault and its `wag` credential come third. Every agent that calls the MCP server needs these steps.